Custom Agent Skills, the instruction packages you create to extend Claude, do not sync across surfaces. A Skill uploaded to claude.ai must be uploaded again to the Claude API before it can be used there. The reverse also holds: Skills uploaded through the API are not available on claude.ai. Claude Code Skills are filesystem-based and stand apart from both. Manage and upload a Skill separately for each surface where you want it.